An engineering administrator switched off dynamic workflows for his organization on the Claude Code admin settings page, https://claude.ai/admin-settings/claude-code. A few days later a developer mentions that she ran one that morning, and he suspects that the toggle didn't save.

The more likely explanation is an LLM gateway, a service that sits between Claude Code and the model provider. In sessions where `ANTHROPIC_BASE_URL` points at such a gateway, developers can still run dynamic workflows after the admin page turns them off. The developer can confirm this with `/status`: in those sessions the `Organization policy` line reads `not fetched with a custom ANTHROPIC_BASE_URL`.

The fix is in a managed settings file or MDM policy. Setting `disableWorkflows` to `true` keeps workflows off. Setting `allowedProviders` to `["anthropic"]` blocks gateway and cloud provider sessions, and requires Claude Code v2.1.285 or later.